A design agency passed a Claude Code conversation about a storefront redesign to the client's in-house developer, who belongs to a different organization. Continuing it returns a 403 error, and trying other models changes nothing.

In Claude Code and the Claude Agent SDK, continuing a conversation from another organization can cause a 403 error on any model, so the model choice isn't the fix. The conversation needs a credential from the organization it came from, here the agency's.

Begin by unsetting any key or token from another organization, because it can override other credentials. Then sign in to the agency's organization on a personal machine, use its Workload Identity Federation settings in a workload, or, lacking both, use one of its Developer API keys. If the developer can't access the agency's organization at all, the remaining option is to start a new conversation.